After reading exit comments from departing clients, a retail bank's customer experience manager is puzzled: her account opening is no slower than that of the bank across the street. Anthropic's financial services guide to building autonomous AI agents argues that customers use a wider yardstick and compare an institution to every other digital experience they have. They can split a dinner bill instantly on a phone, yet opening a new account takes days, and the guide says they are not being unreasonable. Each friction point, it argues, pushes them toward competitors who have made finance feel effortless. Because customer acquisition costs are "through the roof", losing loyal customers over clunky processes "hits twice as hard". On the guide's reasoning, the benchmark for her process includes the apps on her customers' phones.